An engineer reading a CI failure notification, a metric alert, a dashboard or an incident runbook often needs Claude Code open in a particular repo with a prepared question. Embedding a `claude-cli://` deep link there provides it, for instance with the failing job's name or a diagnostic prompt already filled in. This works only where custom URL schemes are permitted. GitHub-rendered Markdown does not allow `claude-cli://`, so a link in a GitHub README, issue or wiki shows only its label.